The model picker in Claude Desktop connected to Claude for Government lists the models that your organization gives you. It is possible to sign in successfully and still find the picker empty. When that happens, the person to contact is your organization's owner, who should be asked to check your access.